**When the image count passes 20**

More than 20 images in one request triggers a stricter per-image limit on the Claude API, so a capture that was accepted early in a browsing session can exceed the limit later. Images over that limit, or over the model's image size limits, are rejected, with no automatic downscaling for toolset images. Shrink them yourself, and undo the shrink on incoming coordinates: after halving an image, double `x` and `y` before sending the action to the browser. This applies to the `screenshot` and `zoom` members of the browser use tool, `browser_toolset_20260801`.